`claude_in_chrome` is the `product_surface` value for Claude in Chrome sessions in the Compliance API. Since September 18, 2026, the local session endpoints also return transcripts of these sessions. The capability is in beta for Claude Enterprise organizations. It works with an existing Compliance Access Key and the `read:compliance_user_data` scope.